**Q: To save effort I snapshot the tabs after the whole batch runs and attach that to the last result. Any problem?**

Yes, two. When Claude issues several calls to the browser use tool (`browser_toolset_20260801`) in one turn on the Claude API, the `browser_state` block, your report of tabs and side effects, belongs on the result of the particular call during which the change happened. If the second of four calls opens a tab, the second result carries the block.

Tab-management calls are the other issue. Each successful `new_tab`, `switch_tab`, `close_tab` or `list_tabs` result needs a block of its own, since that block is its entire `content`. This holds even if an earlier result in the turn already reported identical state.